**Q: I kept my AI grader simple and ask only for a number from 1 to 10, since extra fields seemed like waste. Why does nearly everything score about 6?**

The number-only request is the likely cause. Claude Academy's Claude with Amazon Bedrock course observes, about models in general rather than one named version, that they tend to default to middling scores around 6 when a grading prompt lacks supporting context. Its key insight for a model grader (an AI model that scores another output) is to ask for strengths, weaknesses and reasoning alongside the score:

```
- "strengths": An array of 1-3 key strengths
- "weaknesses": An array of 1-3 key areas for improvement
- "reasoning": A concise explanation of your assessment
- "score": A number between 1-10
```

Add those three fields to your grading prompt.